**Figures drawn from the filings themselves**

A business reporter pastes pages of two 10-K filings (annual SEC reports) into a chat by hand, because she wants numbers taken from those documents. A developer on her desk can replace that routine with LlamaIndex's Python `SubQuestionQueryEngine`, giving it one retrieval tool per filing. The Claude Cookbook notebook "SubQuestionQueryEngine" (March 1, 2024) does this with Claude Opus 5.5 (`claude-opus-5-5`) set as the LLM, indexing the first 100 pages of each report:

```python
from llama_index.core import SimpleDirectoryReader, VectorStoreIndex

uber_docs = SimpleDirectoryReader(input_files=["uber_2021.pdf"]).load_data()
uber_index = VectorStoreIndex.from_documents(uber_docs[:100])
uber_engine = uber_index.as_query_engine(similarity_top_k=5)
```

For "Compare the investments made by Uber and Lyft", Claude's sub-answers rested on the retrieved text and opened with phrases such as "Based on the context provided". They reported that Uber invested approximately $5.0 billion in 2021, and that Lyft purchased $3.8 billion of marketable securities and $0.5 billion of term deposits that year.